Filesystem, the Claude plugin marketplace extension that lets Claude read and write local files, is built on an underlying package. Its listing identifies that package as @modelcontextprotocol/server-filesystem and gives the version as v2026.7.4. In the listing's own words: "Underneath the hood, it uses @modelcontextprotocol/server-filesystem v2026.7.4."